Request parameters go first and the tool list second when C# code asks the Claude API's SDK for a tool runner, the beta helper that executes tools and repeats requests for you. One awaited call, `RunUntilDoneAsync()`, then carries the loop to its end. Every listed tool, such as `getWeatherTool` below, has a `Definition`: a `BetaTool` with `Name`, `Description` and `InputSchema`, whose `Properties` is a `Dictionary<string, JsonElement>` accompanied by `Required`. The object holding that definition is a `BetaRunnableTool`.

```csharp
var client = new AnthropicClient();

var runner = client.Beta.Messages.ToolRunner(
    new MessageCreateParams
    {
        Model = Model.ClaudeOpus5_6,
        MaxTokens = 1024,
        Messages = [new BetaUserMessageParam { Content = "What's the weather in San Francisco?" }],
    },
    [getWeatherTool]
);

Console.WriteLine(await runner.RunUntilDoneAsync());
```